Each school that uses Amara's timetabling product runs its own sign-in server at its own address. She lists her remote MCP server in Claude's directory with a **URL pattern**, a regular expression that each customer's URL must match, and now has to choose how Claude gets an OAuth client at all those servers.

For a URL pattern, the order of preference is:

1. **Client ID Metadata Document (CIMD).** Every customer's authorization server must advertise both `"client_id_metadata_document_supported": true` and `"none"` in `token_endpoint_auth_methods_supported`.
2. **Dynamic Client Registration (DCR).** Every customer's authorization server must expose a `registration_endpoint`.
3. **Credentials entered at connection time**, when the customers' servers support neither. Each customer then has to create an OAuth client for Claude themselves.

Amara checks the schools' metadata for the two CIMD values first. The third choice would put setup work on every school.